`This repository is a partial clone` appears in a Claude Code error when worktree creation fails. A git worktree is a separate working directory with its own files and branch, and this error means that Claude Code couldn't fetch every git object the worktree's starting commit needs. The message includes a sentence ending in `try again`, and that sentence names the step to take. After taking it, retry from the same shell: either start `claude` there and ask for the worktree again, or run the command below.

```bash
claude --worktree
```